**Q: Since Claude summarizes old messages in long chats, I figured staying in one giant thread saves usage. I'm nearly at my limit, so should I keep going there?**

It works the other way. Longer conversations that trigger automatic context management consume more of your usage limit. That feature, available when code execution is enabled, has Claude summarize earlier messages as a chat nears the context window limit. It lets the conversation continue, but the long thread costs more of your allowance.

The usage limit is your budget for how much you can interact with Claude over a period of time. When you're approaching it in a longer chat, try starting a new conversation.